**Q: Our tracing vendor is migrating us to a regional domain. Do the saved auth headers on my Claude OpenTelemetry destination carry over?**

They don't when the host changes. If you edit the **OTLP endpoint URL** of a destination so that it points to another host, you must enter the header values again, so have the API key or token ready before you start.

Check the **Traces endpoint URL** field as well. If the destination has one, either give it the same new host or clear it. You make these edits in the Claude Console by clicking the destination on the OpenTelemetry settings page, with the **Workspace** filter showing **All**, and then clicking **Save**.